**Q: How does a Sign in with Claude app go from a handful of testers to the general public? Is the path the same for everyone?**

After testing, you publish the OAuth app for Anthropic's review, and approval lets any Claude user sign in. The feature is in beta, and four cases differ:

- **Linked billing:** Follow Linked billing's own test-and-publish steps. The sign-in rules still apply.
- **Organization-only apps:** No review is needed to go live.
- **Invoiced billing:** If Anthropic invoices your organization, the app is live as soon as you publish it, and changes need no review.
- **EU default workspace:** The Claude Console can't send an app or a change for review, so contact Anthropic support.